# The life of a Bundle credential in the Claude Tag API

In the Claude Tag API, which is in beta and offered only to Claude Enterprise organizations, a Bundle holds credentials (IDs starting with `apc_`) and domain entries (IDs starting with `apr_`). Following one credential from creation to removal shows how repeats behave at each stage.

When a script adds a credential and then adds it again, the Bundle still has one. The second request returns `409` with `credential_already_exists`. Domain entries mirror this with `domain_already_exists`. Repeated attachment of the Bundle itself is quieter: the response is `200`, containing the Bundle target created the first time.

Reading the credential back exposes the `type` of its authentication. That field is open-ended, as are the `type` fields of a domain entry's action, a Bundle target, a setting's source, a guest policy and a reply mode. New values can appear at any time, so a parser should pass an unknown one through as a plain string.

Updates follow a general rule with one exception. A request that alters nothing writes nothing, unless it includes the credential's secret. Sending the secret always advances `updated_at` (`updatedAt` in Java and PHP, `UpdatedAt` in C# and Go), even when nothing else differs. A newer timestamp on a credential therefore doesn't prove that any value changed.

At the end, a `DELETE` removes the credential, and repeating it safely returns `404` because nothing is left to remove. That status on a credential's ID has another explanation as well: the ID also returns `404` after a person replaces the secret in claude.ai. A script that meets this status should allow for both histories before reporting that the credential was deleted.